A restaurant group's finance analyst notices that utilities expense looks doubled in March. She also sees that the monthly cleaning accrual has been the same figure for a year, even though the contract changed.

The journal-entry-prep skill in Anthropic's finance plugin names both patterns among its common errors. A missing reversal is an accrual entry that was not set to auto-reverse, and the result is double-counting. The skill's review checklist covers this by having the reviewer confirm that auto-reversal is set appropriately, because accruals should reverse. Stale accruals are recurring accruals that have not been updated for changed circumstances, which matches the unchanged cleaning figure. She can check whether February's utilities accrual was flagged to reverse and revise the cleaning accrual to fit the new contract terms.